`ant --version` is the check to run after installing the `ant` CLI, the terminal tool for the Claude API. It confirms that the installation is in place.

```bash
ant --version
```

For a copy that was installed with curl, updating means repeating the original install command:

```bash
curl -fsSL https://platform.claude.com/install/ant.sh | sh
```

This update method is the one given for curl installations specifically.